Which platform holds a household is for the advisor to tell Claude, not for Claude to discover by searching. If a name doesn't resolve in the first of two connected platforms, the instructed move is a question such as "I couldn't find a Lindqvist household in Addepar — is Orion their book of record, or do they go by another name?" A match, several candidates or an unreadable error prompt the book-of-record question too, ahead of any other call to either platform. This is part of the Ask-Once, Then Route Convention in Anthropic's portfolio-rebalance-review skill, from the Claude for Financial Advisors plugin.